**Our release job uploads a plugin version and promotes it right away. Sometimes we get a 409, and once we got a 400 mentioning a scan. What's the difference?**

Both come from content scanning in the Claude Enterprise Plugins API, and `error.details.error_code` tells them apart.

The 409 is `scan_pending`. The version's `content_scan` still reads `processing`, so this is a matter of timing: wait until the scan finishes, then retry.

The 400 is `scan_failed`. Here the scan blocks the version, and a blocked version cannot be served to members. One remedy is to choose another version as the served version. A 409 can also mean a taken name or a conflicting upload, so branch on the code, not on the status alone.